Sam's scheduling assistant can only search for free slots once the user connects a calendar, which often happens mid-chat. His workaround rewrites the `tools:` list at that moment, and changing `tools:` mid-conversation misses the prompt cache for everything sent so far.

The Anthropic Ruby SDK's beta tool runner, which executes Claude's tool calls in a loop, has `#add_tools` and `#remove_tools` for this. With the `inline-tools-2026-09-15` beta they send a tool change as a message instead, and `tools:` stays exactly as first passed. The runner doesn't add the beta itself, so Sam passes it:

```ruby
runner = client.beta.messages.tool_runner(
  model: "claude-sonnet-5-6",
  max_tokens: 1024,
  betas: ["inline-tools-2026-09-15"],
  messages: [{role: "user", content: "Find a slot for a 30 minute call."}],
  tools: [GetTime.new]
)

find_free_slots = FindFreeSlots.new
runner.each_message do |message|
  runner.add_tools(find_free_slots) if calendar.just_connected?
  runner.remove_tools(find_free_slots) if calendar.just_disconnected?
end
```

`GetTime`, `FindFreeSlots` and `calendar` are Sam's own code.